**Polyglot team here. Which languages are covered for Claude Models on Google Cloud (Anthropic managed), is there a command-line route, and what has to exist before any of it works?**

Eight languages have SDK clients for Claude Models on Google Cloud (Anthropic managed): Python, TypeScript, Go, C#, Java, PHP, Ruby and Rust. Every one of these clients is in beta. For the command line, the `ant` CLI works with the platform too, and with it there is no client object to construct.

First-time setup has three parts that come before your code: a Google Cloud Marketplace subscription, two services that must be enabled, and an Anthropic organization. Once those are in place, install the latest release of the SDK for each language you use.